**Under California privacy law, I believe the privacy notice has to come no later than the moment you collect the data. Is that what Anthropic's legal plugin says, and what about vendors?**

That matches it. The `compliance-check` skill in Anthropic's Legal Productivity Plugin says that the CCPA/CPRA (California Consumer Privacy Act / California Privacy Rights Act) requires a privacy notice at or before collection. The notice must describe the categories of personal information collected and the purposes. On service providers, the skill says that contracts with them must restrict use of personal information to the specified business purpose. Both points appear among its key CCPA/CPRA obligations. The skill does not provide legal advice and says that qualified legal professionals should review its assessments.